JAKALA's Activation business runs media, campaign, and engagement delivery for global clients. Before it adopted Claude, its senior planners on multi-market accounts spent 40 to 60 percent of the week assembling data, building reports, and stress-testing hypotheses, according to Anthropic's case study. One complete optimization loop on a complex multi-channel account took 5 to 7 working days. The loop involved pulling data from 8 to 12 systems, hand-consolidating it in business intelligence tools, running scenarios, building a deck, and presenting it to the client.